"How do we already do this elsewhere?" is usually the first review question in anthropics/anthropic-sdk-csharp, so new code copies the shape of its existing siblings. Serializing a Microsoft.Extensions.AI (MEAI) value avoids reflection and uses `AIJsonUtilities.DefaultOptions.GetTypeInfo(...)`. Passing an option through MEAI relies on `AdditionalProperties[nameof(Tool.X)]`. An option attached to a single piece of content takes an `anthropic:`-prefixed key, following `WithCacheControl`, and a new aggregator comes with a `CollectAsync` extension modelled on `SseAggregatorExtensions`. The Anthropic C# SDK's contributor guide, CLAUDE.md, lists these precedents in its style notes.